# Self-test: true or false on the Claude Compliance API

In these statements about Anthropic's Compliance API, local sessions run on users' machines and remote sessions run in the cloud.

**1. A list endpoint has no ID in its path, so it cannot return 404.**
False. Any endpoint, lists included, can answer with a 404 whose whole message is `Not found`. That bare message means the request did not authenticate or the path does not exist.

**2. A bare `Not found` carries that meaning on every endpoint.**
False. When the Security posture endpoint returns it, the message does not indicate failed authentication.

**3. `Local sessions are not available.` tells you something about the session you asked for.**
False. This 404 is independent of the session ID. While the local session endpoints are unavailable to your parent organization, all of them return it, even the list call. The state can be temporary, so IDs waiting in a queue should stay there.

**4. A remote session can exist while its messages endpoint returns 404.**
True. A session in `pending` status is still being provisioned and has no transcript. The 404 lasts until the session starts.

**5. A string such as `claude_chat_created` is only a label for humans.**
False. It is an activity type, and it is a valid value for the `activity_types[]` filter on the Activity Feed:

```http
GET /v1/compliance/activities?activity_types[]=claude_chat_created
x-api-key: sk-ant-api01-...
```

The key on that request needs `read:compliance_activities` or `read:org_audit`.